**The `claude_code` preset with Claude Opus 5**

The `claude_code` preset is a system prompt option in the Claude Agent SDK under which Claude Code builds its own system prompt. When the query's model is Claude Opus 5, that prompt gains an extra line telling Claude not to call the Agent tool unless it's asked to. The Agent tool is the tool through which Claude invokes subagents, the separate agent instances that handle delegated subtasks. The preset doesn't remove the tool: it stays available to Claude.